**The Dockerfile for a spawn-script sandbox**

This Dockerfile builds the image that a Claude Managed Agents (beta) spawn script launches per session. It installs the `ant` CLI and makes `ant beta:worker run` the entrypoint, so the sandbox reads session details from environment variables, handles the session, and exits. `your-base-image` must provide `/bin/bash`. `curl` serves only to download `ant` during the build.

```dockerfile
FROM your-base-image
ARG ANT_VERSION=2.24.0
ARG TARGETARCH
RUN ARCH=$([ "$TARGETARCH" = "arm64" ] && echo arm64 || echo amd64) && \
    curl -fsSL "https://github.com/anthropics/anthropic-cli/releases/download/v${ANT_VERSION}/ant_${ANT_VERSION}_linux_${ARCH}.tar.gz" \
    | tar -xz -C /usr/local/bin ant
WORKDIR /workspace
VOLUME /workspace
ENTRYPOINT ["ant", "beta:worker", "run"]
```